After a long afternoon of building Salesforce objects in Claude Code, an admin named Beatriz wants to note how well the session went. She also wonders whether the assistant could file such a score without her asking.

The Salesforce Development plugin has a command for the first wish and a rule that answers the second. The `/feedback` command records a quick 1-5 satisfaction rating as local usage telemetry. To leave a rating, Beatriz runs it herself:

```
/feedback
```

The plugin's Claude marketplace listing describes the command as "Manual-only — never dispatched by the model." That means the model does not invoke `/feedback`, and the command runs only when a person such as Beatriz chooses to run it.